Noor, a QA engineer, corrected a hook in `settings.json`, but the `/hooks` screen in Claude Code, which lists active hook configurations, still displayed the old text several seconds later. She wondered whether her save had failed.

The view may simply be stale. Running `/hooks` again refreshes it, and no restart is required for the edit itself.

On the second run the new definition appeared, yet the hook still did nothing. At that point the useful move is to observe hook evaluation as it happens. Noor starts a session with debugging on:

```bash
claude --debug
```

She then asks Claude to do something that makes the tool call her hook targets, such as editing a file, and watches how Claude Code evaluates the hook for that call.